While Claude reasons through a hard question, users of Arjun's analytics tool stare at a spinner. He fakes a progress counter with a timer, but he would prefer a figure tied to the real stream. His code uses the Anthropic TypeScript SDK.

The thinking-token-count beta fits. Version 0.98.0, released on 2026-05-21, added support for it, and it gives estimated tokens in thinking block deltas, the incremental pieces of a thinking block that arrive when streaming. Three conditions apply: it was added as a beta, it concerns streaming, and the counts are estimates.

Arjun is also investigating his caching. Version 0.96.0, released on 2026-05-13, added support for the cache diagnostics beta. Cache diagnostics became generally available in version 0.129.0 (2026-09-28), with `diagnostics` on `Message` and `MessageCreateParams`.